**Lookup sheet: does my model ID support Agent Skills?**

Agent Skills package instructions, metadata, and optional resources that Claude uses when they are relevant. To confirm support, find the exact model ID below, then check the platform and the shape of the request.

**Step 1: the model family**

*Fable*
- `claude-fable-5-2`
- `claude-fable-5-1`
- `claude-fable-5`

*Mythos*
- `claude-mythos-5-2`
- `claude-mythos-5-1`
- `claude-mythos-5`
- `claude-mythos-preview`

*Opus*
- `claude-opus-5-6`, `claude-opus-5-5`, `claude-opus-5`
- `claude-opus-4-8`, `claude-opus-4-7`, `claude-opus-4-6`
- `claude-opus-4-5-20251101`

*Sonnet*
- `claude-sonnet-5-6`, `claude-sonnet-5-5`, `claude-sonnet-5`
- `claude-sonnet-4-6`

*Haiku*
- `claude-haiku-5-5`
- `claude-haiku-4-5-20251001`

Two IDs carry a date suffix, `claude-opus-4-5-20251101` and `claude-haiku-4-5-20251001`, so copy those in full. Mythos is the only family on the list with a preview model.

**Step 2: the platform**

The feature is stable on the Claude API, on Claude Platform on AWS, and on Claude Models on Google Cloud (Anthropic managed). It is also stable on Microsoft Foundry, where it is limited to deployments hosted on Anthropic and the skill version download endpoint is not supported.

**Step 3: the request**

A supported model and platform are not enough by themselves. With the Messages API, Skills execute inside the container that belongs to the code execution tool, so that tool has to be part of the request. The Skills themselves go in `container.skills`, where every entry gives a `type` and a `skill_id`. A request to `claude-mythos-5-1` or `claude-haiku-5-5` that names Skills but omits the code execution tool is missing a required piece.